For calls and texts, four services are named in the Claude marketplace listing of one sales plugin: Aircall, RingCentral, Twilio and Quo. Zapier is the route by which the plugin works with each of them. A sales team that phones or messages its leads on one of these four would find that support in Zapier for Sales, a plugin for working leads and deals from Claude.